**Q: On Claude Fable 5 I forced tool calls with `tool_choice`. What do I use on Claude Fable 5.2?**

Claude Fable 5.2 returns a 400 error for `{type: "any"}` and `{type: "tool", ...}`. Replace them with `{type: "auto"}`, an explicit instruction naming the tool, and `strict: true` on the tool so the call matches your schema. If you forced a tool only to get schema-valid JSON, switch to JSON outputs.

The instruction normally goes in the `user` turn. When your application requires the call, put it in a mid-conversation `role: "system"` message after the latest `user` turn, on platforms that support those messages.

One exception applies: organizations with customer-managed encryption keys can't use strict tool use or JSON outputs with Claude Fable 5.2, so they keep `auto` plus the instruction and validate tool input in code.